Olu writes the onboarding guide for a consultancy whose engineers reach Claude Code through several providers. He wants to state which version people get when they choose a model by its short name.

In Claude Code, the `opus` alias gives Opus 5.6 and the `sonnet` alias gives Sonnet 5.6 on the Anthropic API, Claude Platform on AWS, Claude Models on Google Cloud (Anthropic managed), Amazon Bedrock, Google Cloud's Agent Platform and Microsoft Foundry. In Claude apps gateway sessions, the gateway sets both.

An alias can give an earlier version on Amazon Bedrock with Mantle or in a region that keeps an older version, when the organization hasn't allowed the listed version, or when `opus` is saved and fast mode is on.

His guide should tell engineers to use Claude Code v2.1.354 or later with these two models:

```bash
claude update
```